Two colleagues at a logistics startup want to call Claude from their terminals. One manages everything on her laptop with Homebrew, and the other writes Go all day and has no package manager set up. Both can install `ant`, the official Claude Platform CLI that puts the Claude API in the terminal, because it offers two installation routes.

The Homebrew user installs it from Anthropic's tap:

```sh
brew install anthropics/tap/ant
```

The Go developer needs Go version 1.22 or later, and then runs:

```sh
go install 'github.com/anthropics/anthropic-cli/v2/cmd/ant@latest'
```

The module path includes `/v2/cmd/ant`. With the Go route, the binary lands in the Go bin directory, `$HOME/go/bin` by default, which must be on the PATH for the shell to find `ant`.